`GOOGLE_APPLICATION_CREDENTIALS` is what a launcher on an SSH host sets to the path of a Google credentials file stored on that host. The step is necessary because Claude Desktop passes no credential when a launcher starts a Code session over SSH with Claude Models on Google Cloud (Anthropic managed). Before Claude Desktop 20.12914.0, only two setups work for SSH sessions with this provider: a launcher on the host, or a helper script on the user's device. If the file is a service account key, a long-lived secret, make it readable only by the SSH user.